# Worked example: from a name to resume content with the Claude Agent SDK

Suppose a developer wants to see how an application built on the Claude Agent SDK can research a person and write up the findings. The `anthropics/claude-agent-sdk-demos` repository contains a fitting example in its `resume-generator` directory: the Resume Generator, which produces professional resumes using the SDK together with web search capabilities.

The developer picks a subject, an engineer named Daniel Okafor, and follows what the demo does with that name.

**It searches.** The opening move is `WebSearch`, used to research Daniel's professional background on the web.

**It draws on several kinds of sources.** The research covers LinkedIn, company pages, news and GitHub.

**It collects what a resume needs.** From that research the demo gathers information in four categories:

- the current role that Daniel holds
- his past experience
- his education
- his skills

**It turns to the document.** With the information gathered, the work shifts from research to Word document generation, which the demo handles with the `docx` library.

Asked afterward to summarize the demo for a colleague, the developer can describe it in one sentence: the Resume Generator uses `WebSearch` to learn about a person's role, experience, education and skills from LinkedIn, company pages, news and GitHub, and it uses the `docx` library to put that material into a Word resume.